**Can a fetched webpage sway a Managed Agents permission decision?**

It can. A page that an agent fetches in a Claude Managed Agents session is never taken as a statement of what the developer wants, yet it remains readable by the server, and its wording may affect a verdict, including in the direction of letting a call run. The same holds for tool results, responses from MCP servers and messages passed between session threads. This applies to tools using the `auto` permission policy, which has each call evaluated on the server.